**Q: Writing a validator for download events in my browser executor. What are the field constraints?**

For download entries in the `state_changes` of a `browser_state` block, the browser use tool (`browser_toolset_20260801`) sets these rules:

- An entry may contain only the fields declared for its `type`. All three types have `download_id` and `url`; `path` and `size_bytes` belong to `download_completed`, and `error` belongs to `download_failed`.
- `size_bytes` must be an integer of zero or more.
- `download_id` can't be an empty string.
- `download_id`, `url`, `path` and `error` are each capped at 4,096 characters.
- Those four strings can't contain control characters or Unicode line or paragraph separators.

A `download_started` entry with a `size_bytes` field, for instance, should fail your check.